`tool_use_id` and its sibling `custom_tool_use_id` change spelling across the SDKs for Claude Managed Agents (beta). The first identifies the call in a `user.tool_confirmation` event, and the second identifies it in a `user.custom_tool_result` event.

| Field | Java | PHP | C# and Go |
| --- | --- | --- | --- |
| `tool_use_id` | `toolUseId` | `toolUseID` | `ToolUseID` |
| `custom_tool_use_id` | `customToolUseId` | `customToolUseID` | `CustomToolUseID` |

Java and PHP differ only in the final letter, lowercase `d` in Java and uppercase `D` in PHP.